An operations analyst at a textile mill spends his week on database queries, alerts, dashboards and budget questions, and never touches app deployment. He wants to know whether a Claude connector for factory systems has anything for that side of the work.

The IronFlock connector does. Beyond its app and release tools, its Claude marketplace listing names these tools, grouped here by what the names suggest:

- Data and cost: `execute_sql`, `delete_transform`, `estimate_project_cost`
- Alarms: `create_alarm`, `delete_alarm`
- Appliances: `get_appliance_health`, `get_appliance_logs`
- Documentation: `docs_search`
- Boards, charts and dashboards: `ask_board_builder`, `describe_chart_types`, `get_dashboard_details`, `get_dashboard_image`

Several of these line up with capabilities the listing describes, such as querying project databases, configuring alarms, monitoring device health and estimating deployment costs. To use them he needs an IronFlock account and API key, and his access follows the key's scope and his existing IronFlock permissions.